**Agent updated, coordinator updated, session-start code checked. Am I finished with the approval change?**

One step remains: replacing the sessions that already exist. In Claude Managed Agents on Amazon Bedrock (beta), an agent update doesn't reach existing sessions, so setting `{"type": "always_ask"}` on the agent doesn't make their tool calls wait for a person.

Archive each existing session of the agent and start a new one in its place. Do the same for each existing session of any coordinator that lists the agent.

Your client also has to answer the calls that now wait. A session with a waiting call waits with no time limit until the client responds to the confirmation request or interrupts the session, and each confirmation goes in its own request.